A field-service app for appliance technicians calls Claude Fable 5.2 through a cloud platform. After the app removes oversized photos from earlier turns, requests start returning 400. Suppose this platform does not offer the preserved-thinking controls, so the developer can't ask the API to discard the bad blocks.

The 400 comes from the preserved-thinking check, which requires each `thinking` block to arrive with the same system prompt, tools and earlier messages that produced it. Normally a developer measures the damage by opting test requests into `drop_block`. Where the controls aren't offered, that opt-in test does not apply.

Recovery on such a platform is strip-and-retry: strip the thinking and send the request again. Record the strip and persist it with the stored conversation, since a stale block fails again on every later request that replays it.